**Zoom GraphQL API authentication**

The Zoom GraphQL API (beta) authenticates with the same OAuth 2.0 scheme as the Zoom REST API, according to the partner-built Zoom plugin's GraphQL reference in Anthropic's knowledge-work-plugins repository. Server-to-Server OAuth is supported, and so is user-authorized OAuth. An access token is valid for 1 hour. Each request carries the token as a bearer credential along with a JSON content type:

```javascript
const headers = {
  'Authorization': `Bearer ${accessToken}`,
  'Content-Type': 'application/json'
};
```